**Worked example: which Java SDK release does a live agent console need?**

A developer is writing a console that shows Claude output as it streams, using the Anthropic Java SDK. A delta is an incremental piece of a streamed result. The project is pinned to 2.33.0, and the console has five requirements.

*Requirement 1: show estimated tokens while thinking streams.* The thinking-token-count beta gives estimated tokens in thinking block deltas when streaming. Support was added in 2.34.0 (2026-05-21). It is a beta, and the figures are estimates.

*Requirement 2: handle `system.message` streaming events.* Two releases look relevant. Version 2.35.0 (2026-05-28) added mid-conversation system blocks, along with claude-opus-4-8 and `usage.output_tokens_details`. Client support for the `system.message` streaming events came separately in 2.44.0 (2026-06-24), which is the number that counts here.

*Requirement 3: stream event deltas from Claude Managed Agents.* Event delta streaming was part of 2.47.0 (2026-06-30), together with agent overrides, reverse pagination, vault credential injection scoping, and agent and deployment webhook events.

*Requirement 4: preview an `agent.message`.* Version 2.49.0 (2026-07-16) shipped a session delta accumulator helper for `agent.message` previews. Dreaming and MCP Tunnels arrived in that release as well.

*Requirement 5: stream deltas for threads.* Threads delta streaming was added in 2.50.0 (2026-07-22), next to Managed Agents model effort and initial session events.

*Result.* The five requirements map to 2.34.0, 2.44.0, 2.47.0, 2.49.0 and 2.50.0. The highest is 2.50.0, so the developer upgrades to that release or a later one. Dropping threads delta streaming would lower the floor to 2.49.0, and dropping the preview helper as well would lower it to 2.47.0.